Does a strongly typed client restrict you to what has been documented? For C# developers calling the Claude API, the answer is no. The typing exists so that documented functionality is convenient to call, and parts of the API that are undocumented, or not yet supported by the library, can still be worked with through the same library: the Anthropic C# SDK.